An Authorization Decision Package is the end product of a two-stage prior authorization workflow. Before it exists, an Intake & Assessment stage has validated the data, extracted clinical information and assessed medical necessity, and a Decision & Notification stage has generated the authorization decision and the provider notification. These stages are Subskill 1 and Subskill 2 of `prior-auth-review-skill`, published in Anthropic's GitHub repository anthropics/healthcare.